After adding `--format raw` to a command in a backup job, a mining company's sysadmin noticed that the saved file of Claude Tag channels shrank to 20 entries. The same command without the flag had saved everything.

The flag changes who does the paging. For lists in the Claude Tag API (beta, Claude Enterprise only), the `ant` CLI, whose commands sit under `ant beta:organization:claude-tag`, normally requests more pages by itself, as does the SDK's auto-paginating iterator. In those cases `limit` sets only the page size and doesn't cap the total. With `--format raw`, or with cURL, each page has to be requested by hand, so the job saved just the first page at the default size of 20.

He can drop the flag, or keep it and loop: pass each response's `next_page` value unchanged as `page` until the response shows `"next_page": null`.